Left unset, `gateway.replicaCount` is 2 in the Helm chart for a Claude Enterprise MCP tunnel. The value matters when you add another install of a tunnel that already exists. That install reuses the tunnel's ID, domain, and routes, and it sets `gateway.replicaCount` so that the installs together run no more than three tunnel clients. Next to an install that runs two clients, the new one has room for one:

```yaml
gateway:
  replicaCount: 1
```